**A Windows laptop refuses to hop through the gateway machine**

Tomás maintains a university lab's compute cluster, which he reaches through an intermediate machine. On his Windows laptop, Claude Desktop shows `ProxyJump isn’t supported` when he opens an SSH session.

On Windows, that message tells him which SSH client is in use. Desktop is connecting with its own built-in client instead of Microsoft's OpenSSH client. All of these messages share that cause:

* `ProxyJump isn’t supported`, or `<host> needs a jump host, which Claude can’t use here`
* `Kerberos isn’t supported`, or `<host> needs Kerberos, which Claude can’t use here`
* `Host key can’t be checked`, or `Claude can’t check <host>’s key here`

Tomás needs Desktop to connect through Microsoft's OpenSSH client. He replaces any Microsoft Store install of Desktop, confirms that `ssh -V` in PowerShell shows `OpenSSH_for_Windows_` 9.4 or later, updates the client if it doesn't, and then quits and reopens Desktop.